`mcpFileUploadsEnabled` (sending files) and `mcpFileDownloadsEnabled` (saving returned files) in Claude Desktop on third-party (3P) each apply to every http server in `managedMcpServers` at once. Enabling one of them therefore affects the whole group of those managed Model Context Protocol (MCP) servers. For that reason, Anthropic says that turning on either setting is only for setups where admins trust each of those servers.